Mei is building an IDE-like coding tool for her company and likes how Claude Code behaves out of the box. She needs just one extra house rule and is nervous about rewriting a whole prompt to get it.

In the Claude Agent SDK, `systemPrompt` with append covers this. She selects the `claude_code` preset, which is the Claude Code CLI's system prompt, and places her text after it.

```typescript
systemPrompt: { type: "preset", preset: "claude_code", append: "Use tabs for indentation." }
```

The Python form uses `system_prompt`:

```python
system_prompt={"type": "preset", "preset": "claude_code", "append": "Use tabs for indentation."}
```

Append permits additions only, so Mei cannot delete anything from the preset this way. In exchange, the preset's tool guidance is preserved and its built-in safety instructions are maintained.